# Groups in Claude Enterprise organizations

A group is a collection of members in a Claude Enterprise plan organization, arranged by team, department, or any other division that suits the company. Groups and group spend limits are available for Enterprise plan organizations.

Three jobs run through groups. The first is spending: a group can carry a per-user spend limit that applies to all of its members, and it can optionally have one shared monthly budget. The second is access: custom roles assigned to groups can determine members' capabilities and permissions. The third is sharing: a project, skill, or plugin shared with a group reaches everyone in it, and access follows membership as it changes.

Groups also govern plugins in chat, Cowork, and Claude Code. Any plugin in the organization's marketplace can have a group-level override that sets it to "Available to install," "Installed by default," "Required," or "Not available" for that group's members.

Administration is divided between two pages:

| Task | Location | Who can do it |
|---|---|---|
| Manage groups | Organization settings > Groups | Owners, Primary Owners, and custom roles with Identity & Access set to "Can manage" |
| Manage group spend limits | Organization settings > Usage | Owners, Primary Owners, and custom roles with Billing set to "Can manage" |

Admins build groups by hand or sync them automatically from an identity provider through SCIM. An organization can hold up to 1000 groups. No cap applies to the number of groups one member joins, but membership in more than 250 can slow performance.